# Troubleshooting downloads from an MCP App in Claude

These entries cover exports from a view, one rendered instance of an MCP App's UI in Claude, built with `@modelcontextprotocol/ext-apps`.

**Clicking the export link does nothing.** Check how the export is started. Claude runs the UI in a sandboxed frame, where `<a download>` links, `blob:` URLs and `data:` URLs start no download. Send the export through `app.downloadFile`.

**The result has `isError: true`.** Tell the user that the download didn't finish. The result can't tell you why: Claude may have refused the request, the user may have canceled, Claude may have closed the **Download file** dialog, or Claude may have been unable to start the download. A result with `isError: false` means that Claude started the download.

**No dialog appeared.** Check the file's extension against the file types that Claude refuses. The blocked list includes `.exe`, `.bat`, `.js`, `.jar`, `.dmg` and `.lnk`.

**One of two quick exports fails.** If the same view sends a second request while the **Download file** dialog is open, one of the two ends with `isError: true`. Wait for each result before sending the next request, or put several files in a single request.

**The saved name has underscores in it.** Characters such as `%`, `:`, `"`, `*`, `<`, `>`, `|`, `~` and `\` in the file name become `_`. Percent-encoding isn't decoded, so `%20` doesn't produce a space. Write a literal space in the `uri`.

**There is no result at all.** The promise rejected. Catch the error to find the cause.